To watch staged restocks, staged listing fixes, a daily digest, and a read-only analysis delegate working over a SQL view, a developer can run one merchant portal. The matching storefront uses the built-in components for memory, checkout, cart, plans, comparison, and search. This pair is the retail example in Claude for commerce, and like every vertical example in that blueprint it has both a storefront and a portal running on fictional data.